A developer at a bookkeeping firm opens the summary page for her new agent and wonders why it has no list of forbidden actions, no paragraph about who the agent serves, and where she should go to watch it work in real time. Her agent came from the `launch-your-agent` skill for Claude Code, which builds on Claude Managed Agents, and these gaps are intentional. The repository's CLAUDE.md says the overview page is kept skimmable, which means it carries no never-dos and no audience prose. The page is also describe-only. For live observability of the agent, the Console still does that job. She can use the overview page for a quick read of how the agent is put together and turn to the Console when she needs to follow it live.